A quantitative researcher is reviewing a colleague's claim that options on an index are overpriced. She wants to know exactly how the historical side of that comparison was measured.

The colleague used `/analyze-option-vol`, from the LSEG Financial Analytics Plugin in Anthropic's anthropics/financial-services repository. Its fifth step calls `tscc_historical_pricing_summaries` with these parameters:

```
interval: "P1D"
tenor: "1Y"
```

That requests one year of history at a one-day interval. From those prices the command computes close-to-close realized volatility, meaning volatility measured from one closing price to the next, over three windows: 20-day, 60-day and 90-day. Each window is then compared with the matching implied vol tenor, so that the backward-looking figure and the option-implied figure cover corresponding horizons. The outcome feeds the report's lead finding on whether implied vol is rich or cheap versus realized.